Two properties of a reported cost matter when an importer loads Claude spending into a ledger kept in dollars. The value arrives as a decimal string, so it needs parsing before any arithmetic. It also counts cents, the lowest unit of USD, so `"730"` means $7.30. This format applies to all costs returned by `/v1/organizations/cost_report`, the cost endpoint of the legacy Usage and Cost API for Claude Console organizations.